A freelance consultant with a crowded calendar wonders whether an assistant could spot a scheduling clash she has overlooked, without her asking it to look. Anthropic's article introducing Claude Duet, an app in which Claude works as a proactive agent, reports a case of this kind. Anthropic gave small business owners and entrepreneurs early access, and one of those testers, Mya, had a call coming up with a potential client. Claude Duet saw the call on her calendar and prepared a brief for it. It also noticed that the call fell right before her flight, and it offered to move the call. "I didn't realize that it was right before my flight," Mya said. "I love that proactivity." The account shows Claude Duet raising the conflict first and offering the change to her.